An elevator-maintenance firm is unsure how to open two recurring agent jobs. One files repair tickets in a vendor's system. The other compiles a monthly fault report and posts it to the team's chat channel. Both touch outside systems, so the developer planned to treat them alike.

For Claude Managed Agents scheduled deployments, the deciding question is whether the run leaves an artifact for the grader to score. The ticket job's work is changing records elsewhere (filing, escalating or closing tickets), which leaves no such artifact, so its `initial_events` start with `user.message`. The fault report is a different case. A run that produces a report, a dataset or a PR keeps its outcome, started with `user.define_outcome` and a starter rubric, even if it then emails or posts the result.

Either event satisfies the rule that `initial_events` contain at least one starting event. The required beta header is `managed-agents-2026-04-01`.